**Q: My Managed Agents session uses subagents and async tools. After a reconnect, my Python client ran a custom tool for a subagent that had already ended. Can I prevent that?**

Yes, by tracking `session.thread_status_terminated` events. In Claude Managed Agents, the async tools setting covers subagent threads, and their waiting calls reach the session stream. On reconnect, a client replays the session history and starts calls that it hasn't handled and that have no result. Those two checks don't reveal that the subagent thread behind a call has terminated, so the client can start the call anyway. Record the `session.thread_status_terminated` events in addition to handled event IDs and results, and drop calls that belong to a terminated thread.